**Finding out whether the app can sit beside the chat**

An internal-tools engineer, Beatriz, has seen apps stay open next to a Claude conversation. She isn't sure that her company's setup allows it for her ticket board.

That area is Claude's side panel for MCP Apps, and it isn't available in every organization or conversation. She tests with a view (one rendered instance of the app's UI) that supports `fullscreen`:

1. Reload Claude on the web, or reload the main Claude Desktop window.
2. Open the app in a conversation that has the unified Claude experience, which combines chat and Cowork. An account whose message box offers a choice of **Chat** or **Cowork** doesn't have it.
3. Look for the expand button, an icon above the inline view.

If no expand button appears, her organization may not have access. The app should keep working without the side panel.